**CDK context variables (riv2025-long-horizon-coding-agent-demo)**

CDK context variables are the deploy-time settings of the AWS CDK stack in anthropics/riv2025-long-horizon-coding-agent-demo, the archived repository built for the AWS re:Invent 2025 long-horizon coding agent demo. There are six of them: `projectName`, `environment`, `vpcId`, `agentCoreRoleName`, `agentRuntimeId` and `logRetentionDays`. Each one is overridden with the `-c` flag when deploying:

```bash
cdk deploy -c key=value
```

The repository's onboarding guide nevertheless says to always use `make deploy-infra`, which passes the correct `vpcId` and `agentCoreRoleName` automatically.